Skip slide is a Claude Slides option that leaves a slide out when you present or download the deck, without deleting it. The slide remains in the deck. Other slide management in Claude Slides happens through the slide thumbnails, which you use to add slides, reorder them or duplicate them.